An agent on Claude Opus 5.6 or Claude Sonnet 5.6 might receive a response that includes a call to its `send_email` tool and still be forbidden from running it. That is the case when structured output failed to match its schema. Such a response can also arrive with nothing in `content`, or with truncated JSON. The Claude API marks it with `stop_reason: "schema_enforcement_failed"`, and the correct handling is to discard the whole response, tool calls included.